**Error: `was found without a corresponding ... block`**

In the Claude API, this error means the follow-up request keeps a waiting server tool from running; `...` stands for text that varies. A server tool counts as waiting when its `server_tool_use` or `mcp_tool_use` block has no result block. The error message and the previous `stop_reason` reveal the reason. Use the first case that matches: the message indicates a missing tool definition, the previous `stop_reason` was `tool_use`, or it was `pause_turn`.